A chief quality officer wants results from one real deployment, with minutes and hours, before she schedules a demo. Anthropic's Carta Healthcare case study gives them for a large health system that abstracts over 22,000 surgical cases annually across 14 hospitals, meaning it extracts registry answers from those patients' records. With Carta's Claude-powered Lighthouse platform, time per routine case dropped from 30 minutes to 15-22 minutes. Complex cases that used to take five or six hours dropped to 90 minutes. Annual time savings reached between 3,667 and 6,050 hours, and Inter-rater Reliability, a data quality score, was consistently at 99%. The case study calls the results immediate.